# How to test a Claude connector upload with curl

An upload under the experimental `io.modelcontextprotocol/files` MCP extension takes two tool calls, with the file transfer between them. Run the sequence with curl before testing in Claude Code.

**1. Send the first call.** Substitute your address, token, tool and arguments. The tool's name goes in both `Mcp-Name` and `params`. Set `size` from a file that you have, and add `digest` if your schema requires it.

```bash
curl --include 'https://mcp.example.com/mcp' \
  --header 'Authorization: Bearer TOKEN' \
  --header 'Content-Type: application/json' \
  --header 'Accept: application/json, text/event-stream' \
  --header 'MCP-Protocol-Version: 2026-07-28' \
  --header 'Mcp-Method: tools/call' \
  --header 'Mcp-Name: save_to_folder' \
  --data '{"jsonrpc": "2.0", "id": 1, "method": "tools/call", "params": {
    "name": "save_to_folder",
    "arguments": {"folderId": "fld_8c1a", "file": {
      "id": "file-1", "name": "Q3 report.pdf",
      "mimeType": "application/pdf", "size": 41204133}},
    "_meta": {
      "io.modelcontextprotocol/protocolVersion": "2026-07-28",
      "io.modelcontextprotocol/clientInfo": {"name": "test", "version": "1"},
      "io.modelcontextprotocol/clientCapabilities": {"extensions": {
        "io.modelcontextprotocol/files": {"upload": {}, "download": {}}}}}}}'
```

The server should reply with an upload request, which contains a `requestState` and a target that says where to send the file.

**2. Send the file.** Use a machine outside your network, replace `FILE` and `URL`, and follow the target's method and headers.

```bash
curl --http1.1 --ipv4 --request PUT --data-binary @FILE \
  --header 'Content-Type: application/pdf' --header 'Expect:' --max-time 80 \
  --output /dev/null --write-out '%{http_code}\n' 'URL'
```

The output is your storage's status, such as `200`. For a target with no `Content-Type`, write `--header 'Content-Type:'` to stop curl from adding one. Above 200 MiB, set `--max-time` to 30 plus one second for each 4 MiB.

**3. Send the second call.** Repeat step 1 with `"id": 2`, and put `"requestState": "..."` beside `"name"` in `params`, filled with the value that the server returned. The tool runs, and its result comes back.